**Q: We tightened our definition of an "active" user last quarter and churn moved. Am I right that the rates before and after can't be compared directly?**

You are. The `/validate-data` skill in the data plugin of Anthropic's knowledge-work-plugins repository calls this denominator shifting: the denominator changes between periods, which makes the rates incomparable. One of its examples is a churn rate that changes because the definition of "active" was updated. The other is a conversion rate that improves because the way "eligible" users are counted was changed. The skill's prevention has two parts, which are to use consistent definitions across all the periods being compared and to note any definition changes.